Incoming events to Farid's bot are all being rejected, and his logs complain about a bad signature. He is an intern at a real estate agency and built the bot from the Zoom plugin's chatbot setup example in Anthropic's knowledge-work-plugins repository.

For an "Invalid signature" error on a Team Chat bot's webhook, the example's fix is to verify that `ZOOM_VERIFICATION_TOKEN` matches the value in Zoom Marketplace. The reason shows in the sample's check, which uses that token as the key for an HMAC-SHA256 hash of the request:

```javascript
const message = `v0:${timestamp}:${JSON.stringify(req.body)}`;
const hash = crypto
  .createHmac('sha256', process.env.ZOOM_VERIFICATION_TOKEN)
  .update(message)
  .digest('hex');
```

The result, prefixed with `v0=`, is compared with the `x-zm-signature` header. A different token produces a different hash, and the handler returns status 401. Farid compares the value in his `.env` file with the one in Zoom Marketplace.